The AgentCore execution role in the Long-Horizon Coding Agent demo (anthropics/riv2025-long-horizon-coding-agent-demo) is an IAM role created manually between the two CDK deployment passes. It needs a trust policy, the document that states who may assume the role, allowing `sts:AssumeRole` for the service principal `bedrock-agentcore.amazonaws.com`. The demo's `LEARNINGS.md` gives it as:

```json
{
  "Version": "2012-10-17",
  "Statement": [{
    "Effect": "Allow",
    "Principal": {"Service": "bedrock-agentcore.amazonaws.com"},
    "Action": "sts:AssumeRole"
  }]
}
```